A private equity associate finds a wrong number deep in a valuation spreadsheet. She has to find the cause, fix it without breaking linked formulas, and then write the memo and build the slides for the investment committee.

Claude for Microsoft 365 works inside Excel, PowerPoint, and Word, the three applications her job spans. Anthropic's guide "The AI investment firm" says that it traces errors to their root cause, and that it builds and edits models while keeping formula relationships intact. It also cites the cells behind its answers, so she can check where a figure came from. When she moves from the model to a memo or a deck, Claude keeps the context. She can repair the model in Excel and then continue in Word and PowerPoint.